To integrate an AI provider such as Anthropic or OpenAI into a Pixeltable pipeline, a user wires the provider up as a computed column in a table. The Pixeltable plugin from the Claude marketplace on claude.com guides the user through that setup for any supported provider, using this slash command:

```
/add-provider
```